**How to check whether the Vanta connector plugin covers a task**

The Vanta connector is a plugin found in the Claude marketplace on claude.com. It lets a user both read from and manage a trust management program held within Vanta. These steps help match a piece of work to the plugin's listed tools, which are the named operations it offers.

1. **Identify the subject of the work.** Note whether it concerns policies, controls, tests, evidence, documents, risk or third parties.

2. **Look for a listed tool on that subject.**
   - Policies appear in `createPolicies` and `checkRemainingPolicyDrafts`.
   - Controls appear in `createControls`, and policies and controls appear together in `createPolicyControlMappings`.
   - Tests appear in `assignTestOwnership`.
   - Evidence and documents appear in `addDocumentsToEvidenceRequest` and `createCustomDocuments`.
   - Risk appears in `createRiskScenarios`.
   - Vendors and third parties appear in `createTPRMVendorCustomFields` and `createThirdPartyTicket`.

3. **Consider the organization's features.** The set of available tools depends on which features the connected organization has enabled.

4. **Consider the user's permissions.** Availability also depends on what the individual user is permitted to do, so two people in the same organization may not have the same tools.

As an illustration, suppose a user sees `createRiskScenarios` and `assignTestOwnership` in the marketplace listing but finds only one of them available after connecting. The two conditions that the listing states for availability, the organization's enabled features and the user's permissions, are the places to look.